**Q: In the last check that Anthropic's earnings-analysis skill runs before delivery, what gets asked about the first page, the numbers, the estimates and the timing?**

That check is the 5-Minute Final Review, an eight-item pass defined by the earnings-analysis skill in the anthropics/financial-services repository. For page 1, it asks whether the rating is clear, the price target is updated and the key takeaways are compelling. For numbers, the reported results must match the company's press release exactly. The estimates item asks whether old vs. new figures are clearly shown and whether the changes are explained. The timeliness item asks whether the earnings update is being published within 48 hours of earnings.